**New to this. How do I get Claude to build one of those artifacts, and how do I fix it if the first try is off?**

Ask Claude for an artifact and describe what you want to see. An artifact is anything Claude makes for you, which can be a document, a dashboard, a prototype or a small interactive tool. When the first version arrives, request changes in plain language. Kevin Martin lays out these steps in "How the Claude Code team uses Artifacts" (December 16, 2026). His article also includes an example of changing an artifact by asking: when the team wants to track another metric on a standing product dashboard, they ask Claude to add it.